**`sandbox.network.strictAllowlist` and `workflowSizeGuideline`**

`sandbox.network.strictAllowlist` and `workflowSizeGuideline` are two settings that version 0.3.219 of the Claude Agent SDK for TypeScript added to the SDK settings types. The first, `sandbox.network.strictAllowlist`, deterministically denies non-allowlisted hosts in sandboxed commands. The second, `workflowSizeGuideline`, sets the size guideline for dynamic workflows, and that guideline is advisory.